Supply chain decisions span a wide horizon, with daily operational response at one end and long-term network, transportation, inventory and production strategy at the other. One Claude Marketplace listing claims to cover that whole range through a live digital twin, a model of the user's current supply chain, driven by agentic AI that blends mathematical optimization, simulation and demand modeling. The product making that claim is Optilogic.